July 1, 2026 is the date on which access to two Claude Platform models came back. Anthropic restored both at once and explained the step in a statement on its news site, found at https://www.anthropic.com/news/redeploying-fable-5. The models concerned, first launched on June 9, 2026, are Claude Fable 5 and Claude Mythos 5, whose model IDs are `claude-fable-5` and `claude-mythos-5`.